No call should appear on a business owner's calendar before they have agreed to it. When Claude suggests times for calling ranked sales leads, it is instructed to hold off on creating any calendar event until the user approves. That condition is one of the approval gates in `lead-triage`, the lead-scoring skill that Anthropic ships in its Small Business plugin in the anthropics/knowledge-work-plugins GitHub repository.